**My UI hides the thinking panel as soon as it sees a `thinking_delta` with an empty string. Now it sometimes hides panels that do have text. What gives?**

An empty delta says nothing about the whole block. In a Claude API stream, an event like this can turn up inside a thinking block that also carries text:

```json
{"type":"content_block_delta","index":0,"delta":{"type":"thinking_delta","thinking":""}}
```

Wait for `content_block_stop` before deciding that a block had no text.

Expect uneven pacing too. The stream processes content in batches, so thinking text can land as a large chunk between smaller ones. Your panel should append whatever arrives without assuming a steady size for each piece.